**Q: Any quick rules of thumb in the StockPilot workshop for spotting a badly placed agent component?**

The StockPilot workshop from Code with Claude 2026 gives three, which it calls smell tests. First, if a tool returns more than 2k tokens, use code execution instead. Second, if you find yourself writing "always do X before Y" in the prompt, that content should become a skill, meaning instructions the agent reads on demand. Third, if a subagent's output is one number, it shouldn't be a subagent. The workshop defines a subagent as a separate agent with its own context window and goal, and it places subagents at the most costly end of its scale of options.